A sports-league scheduling tool retries every failed request from its agent's sandbox, and the log shows a mix of "bad request", "forbidden" and "not found" responses. The developer doubts they share a cause, particularly since one script authenticates with a token and has no API key.

They can share one. On Claude Managed Agents (beta), the Claude API rejects certain calls from cloud sandboxes with `limited` networking, and a call on the restricted list returns a 400, 403, or 404 error. API keys aren't the only credentials involved: Claude API access tokens and other Claude credentials can also fail on the listed calls.

So she should include the token-based script in her review and consider all three status codes when looking for restricted calls. Calls that the restrictions affect are fixed by moving them out of the sandbox.